A Console Admin API key gives access to the Compliance API's Activity Feed. An organization admin creates it in Claude Console. Timing matters for this key: it carries the `read:compliance_activities` scope only if the admin creates it while the Compliance API is enabled for the organization. A key made while the Compliance API is off does not carry that scope.